**Keys for Claude Code's plan sidebar**

The plan sidebar, which `/plan` can open in Claude Code v2.1.346 or later when the session starts in fullscreen mode in a terminal at least 110 columns wide, is controlled from the empty prompt input once the plan is ready. Pressing `Enter` carries out the plan. To comment on a line first, press `→`, move to the line with `↑` and `↓`, type your comment, and press `Enter`.